**The trust model of the Claude Code Base Action**

The Claude Code Base Action (`anthropics/claude-code-base-action`) runs Claude Code as a step in a GitHub Actions workflow. Its README calls it "a thin wrapper that installs and runs Claude Code with the inputs you provide" and states that the action does not enforce any trust boundaries on its own.

The working directory matters as much as the prompt. Running the action in a directory is equivalent to running Claude Code in that directory. Claude reads project-level configuration from there, including `.claude/`, `CLAUDE.md` and `.mcp.json`, and the action's own setup steps run from the same place. The configuration files present in the working directory are therefore the ones that Claude reads.

Responsibility is assigned in one sentence: "The caller is responsible for ensuring the working directory and prompt are trusted." Both items are named, so checking the prompt alone does not meet the requirement.

Some workflows handle input that is untrusted, such as issues, fork pull requests and external comments. For these, the README says to use `anthropics/claude-code-action` instead, and it gives three reasons. First, that action provides actor permission checks. Second, in pull request contexts it restores project configuration from the base ref. Third, it is the supported path for scenarios involving untrusted input.

For background, the README links to Claude Code's security documentation and to the GitHub Actions guidance on `pull_request_target`.